The Claude Code message `No shell command in <name> was run` closes by quoting the `` !`<command>` `` dynamic context command that the Bash or PowerShell tool refused. Every refused character appears as `�`. In one Bash tool example for `/my-skill`, the final line reads:

```text
build.sh --target�dist
```

Locate each `�` and delete the character it represents. That character may sit in the skill or command file itself, or in the arguments or options that were substituted into the file.